**Two Claude docs pages both show prices. Which do I open when?**

*I'm picking a model for a summarization service and keep bouncing between tabs.*

Each page suits a different question. The Pricing page, `https://platform.claude.com/docs/en/about-claude/pricing.md`, gives the current prices per million tokens for input and for output. The Models Overview page, `https://platform.claude.com/docs/en/about-claude/models/overview.md`, puts pricing next to current model IDs, context windows and comparative latency for all Claude models. While you're still choosing a model for the summarizer, Models Overview lets you weigh price against context window and latency in one place. Once you're multiplying expected input and output tokens by their rates, turn to the Pricing page.